**Say a user leaves and I archive their vault, which holds three credentials. How many webhook events should my handler expect?**

Four, if you subscribe to both event types: one `vault.archived` for the vault and three `vault_credential.archived` events, one per underlying credential. In Claude Managed Agents (beta), a vault is the collection of credentials associated with an end user, and archiving it cascades to every credential inside.

`vault_credential.archived` has two possible origins. It fires when you archive a single credential directly, and it fires when the credential is archived as a result of its vault being archived. A handler for it should be written for both cases. Archiving purges the secrets and keeps the records for auditing.